**My error parser for Claude's `/v1/chat/completions` reads `x-request-id` and `error.code`, and it works until a customer's access token gets a 401. Why is that response different?**

That status is an exception to the endpoint's usual format. In linked billing (Claude Platform OAuth, beta), errors on `/v1/chat/completions` normally set `error.type` to `invalid_request_error`, put the error type in `error.code`, and return the ID in `x-request-id`. A `401` for an access token doesn't follow that pattern. It uses the `/v1/messages` error form and the `request-id` header on both `/v1/messages` and `/v1/chat/completions`.

Give your parser a separate branch for it: read the request ID from `request-id` and handle the body as a `/v1/messages` error. This `401` has no linked billing error code.